# Design note: living with a collapsible band in Claude Code

The band is the strip above the Claude Code prompt where mods (plugins that draw their own interface) can place content. In the terminal, whether it is visible is the user's choice, and a mod's design has to allow for that.

**How it gets collapsed.** While a mod draws there, the user can shrink the band to a single row. One way is Ctrl+X then Ctrl+A, which works with the prompt, the band, or a pane focused, and which the user can supplement with other keys through the `abovePrompt:toggle` action. The other is the `[-]` mark at the right end of the expanded band's first row, clickable in fullscreen rendering.

**What remains.** All mod content in the band disappears, replaced by a dim row that names the expand keys as currently bound:

```text
▸ plugin panel hidden · ctrl+x ctrl+a or click to show
```

Those keys bring the band back, as does a click on the row in fullscreen rendering. In the meantime no button in the band can be pressed, Ctrl+X then Tab passes over it, and a band that held keyboard focus at the moment of collapse gives that focus to the prompt.

**How long it lasts.** The state survives `/clear` and holds until the user expands the band or Claude Code next starts, when the band is expanded again. A mod has no means of expanding it.

**Consequence for the design.** A question the user must answer cannot live only in the band. The mod's `ui.render` hook continues to run during a collapse, and `e.props.isCollapsed` tells it the current state, so the mod can show the question somewhere else for just that period. Reading `isCollapsed` needs Claude Code v2.1.321 or later.